Ngozi wants her Model Context Protocol (MCP) shipping server to collect a delivery address, and she plans to reuse a schema from her database: an `address` object nested inside the response, plus a list of parcel objects.

That structure does not fit form mode elicitation, the MCP feature for gathering structured answers from a user through the client. Its `requestedSchema` is limited to flat objects whose properties are strings, numbers, booleans or enums, and multi-select enums are the only array properties allowed. Complex nested structures, other arrays and other advanced JSON Schema features are intentionally unsupported, in order to simplify the client user experience.

Ngozi can flatten the address into top-level fields and ask for a parcel count in place of the list:

```json
{
  "type": "object",
  "properties": {
    "street": { "type": "string" },
    "city": { "type": "string" },
    "parcels": { "type": "integer", "minimum": 1 }
  }
}
```